A platform engineer named Devraj maintains an identity rule for his organization and tracks, in a spreadsheet, which team spaces it is attached to. The sheet keeps drifting from reality, so he wants his Rust tool to read and change those attachments directly.

In the Anthropic Rust SDK, the beta resource `client.beta().organization().federation().rules().workspaces()` manages the workspaces of one federation rule, identified by `federation_rule_id`. It has three methods:

- `list(WorkspaceListParams)` sends a GET to `/v1/organizations/federation_rules/{federation_rule_id}/workspaces` and returns `Page<BetaFederationRuleWorkspace>`.
- `add(WorkspaceAddParams)` sends a POST to the same path and returns one `BetaFederationRuleWorkspace`.
- `remove(WorkspaceRemoveParams)` calls `DELETE /v1/organizations/federation_rules/{federation_rule_id}/workspaces/{workspace_id}` and returns `WorkspaceRemoveResponse`.

```rust
// params: WorkspaceAddParams
client.beta().organization().federation().rules().workspaces().add(params).await
```

Devraj replaces the spreadsheet with `list`, then uses `add` and `remove` whenever a workspace should join or leave the rule.